**Q: My understanding is that the Anthropic TypeScript SDK discourages new runtime dependencies but tolerates a package used only for its types. Is that so? And how are minimum safe versions pinned?**

That is so. CLAUDE.md, the contributor guide in the anthropics/anthropic-sdk-typescript repository, says to use a platform API instead of a new runtime dependency, while a package the SDK imports only for types can be a normal dependency. The guide calls the version minimums security floors. They go under `pnpm.overrides`, scoped to a major version, in this form:

```json
"pkg@N": "^N.x.y"
```